A port logistics firm lets Claude fill long cargo manifests through a tool. Dispatchers want to watch a manifest build up instead of waiting for all of it, and the firm's services span Ruby, Go, Java, C# and PHP.

On streamed Claude API requests, eager input streaming delivers a user-defined tool's input as it is generated. A Ruby tool written as a `BaseTool` subclass turns it on with one line:

```ruby
tool_options eager_input_streaming: true
```

Otherwise, the Go, Java, Ruby, C# and PHP SDKs expose it as a field on the tool param type. The spelling follows the SDK: `EagerInputStreaming`, `.eagerInputStreaming(true)`, `'eagerInputStreaming' => true` or `eager_input_streaming:`.

Since the API then skips validation, tools built from Ruby's `BaseTool`, Java's annotated classes, Go's struct tags or PHP's `BetaRunnableTool` validate inside `run`, or keep the option off.